`discord-community-reporting` is a skill in the Claude marketplace plugin Discord Messages Skills by Automations.app. It does two jobs: it summarizes authorized aggregate Discord community communication outcomes, and it suggests editorial improvements. Automations.app's listing sets two limits on this work, which is done without member profiling and without private scraping.